# Order of operations when the bucket belongs to the customer

With Enterprise Frontier Safeguards (EFS) on Claude Platform, a customer may hold their own Amazon S3 or Google Cloud Storage bucket. Work passes between two parties in a fixed order: the platform organization registers the bucket, the customer creates the bucket and any key, and the platform then links a workspace with EFS to that customer.

**Before registration.** Nothing starts until the platform has onboarded the customer and Anthropic has approved the customer's user profile. While EFS is in beta, one more step belongs here: a conversation with the Anthropic account team before attaching the customer's bucket or registering their key. An attach reaches beyond the one customer, because it can affect whether Transcripts and Safety Cases arrive in the organization's buckets, including the organization's own.

**Between the parties.** After registration, the customer runs the setup in their cloud account. The platform's next move depends on the customer's confirmation that the setup ran.

**After confirmation.** The route determines the finishing action. In the Claude Console it is the **Test setup** button; with the Admin API it is activating the bucket, just as the organization would activate a bucket of its own. Google Cloud Storage adds a pause on either route: 10 minutes after confirmation, so that the grants take effect.

Since the customer may take a while, the Console dialog is often closed by then. Clicking **Finish setup** beside the bucket comes first in that case, followed by **Test setup**.

**Toward the workspace.** In the Console, a bucket can't be selected for a workspace until its test passes, so a passing test has to precede any workspace selection of the customer's bucket.